Tomas, a contractor writing a Python sync job, noticed that the long strings at the bottom of each batch of claude.ai chats looked encoded. He decoded one and began building his own versions to jump ahead in the list.

The Compliance API's List chats endpoint, `GET /v1/compliance/apps/chats`, is not meant to be used that way. Those strings, `last_id` and `first_id`, are opaque pagination cursors. Clients should not parse or interpret them, because the format may change without notice. To move forward, he copies `last_id` from the most recent response unchanged and sends it as the `after_id` query parameter:

```bash
curl "https://api.anthropic.com/v1/compliance/apps/chats?after_id=$LAST_ID" \
    -H 'anthropic-version: 2026-10-21' \
    -H "Authorization: Bearer $ANTHROPIC_COMPLIANCE_API_KEY"
```

Here `$LAST_ID` holds the previous response's `last_id` value. Each new response supplies the cursor for the request after it.